**Device-code mode: the bootstrap server as authorization server**

Device-code mode is the Claude Desktop bootstrap authentication option in which the bootstrap server, the HTTPS endpoint that returns user configuration, also acts as the authorization server. The gateway that the bootstrap server fronts can fill that role instead. Either way, it has to implement RFC 8414 discovery and the RFC 8628 device-code grant. The only MDM key needed is `bootstrapUrl`. When the configuration fetch and inference share an origin, a single sign-in covers both.